`traces/<id>_rep<k>.json` is the naming pattern for transcripts in eval hill-climbing, where a Claude-powered app is improved round by round against a fixed eval. `<id>` identifies the case and `<k>` the rep, meaning the repeat run. One file holding the full transcript is written per rep for every case, whether the case belongs to the train split or the test split. Access is narrower than storage: the analyzer that proposes the next change receives only the train traces.